Seven turns out of 17,750 for Claude Fable 5.2 (counting canceled and rerun attempts), two out of 14,331 for Claude Fable 5.1, and zero for Claude Opus 5.5: that is how many agent turns exceeded 64,000 tokens on Anthropic's internal repository tasks. One of the Fable 5.1 turns went all the way to the limit, whereas the longest Opus 5.5 turn was about 61,000 tokens. The counts come from runs with a 128,000-token output cap on each turn.